`Workflow` is a custom tool defined in Anthropic's Python orchestration mode example for the Claude API, which runs on `claude-opus-5-6`. Orchestration mode is a session-level switch, toggled by mid-conversation system messages, that makes multiagent fan-out the default. The tool splits a large task into independent subtasks, runs them as parallel agents and collects their results. Its `input_schema` has a single property, `subtasks`, which is required:

```python
"input_schema": {
    "type": "object",
    "properties": {
        "subtasks": {
            "type": "array",
            "items": {"type": "string"},
            "description": "Independent subtask prompts to run as parallel agents",
        }
    },
    "required": ["subtasks"],
},
```